During code review, Fatima spots a line in a teammate's editor extension: it switches to the older handshake only when the local server returns `-32601`. The teammate says it passed against the one old server on his laptop.

Fatima blocks the change, because the Model Context Protocol (MCP) stdio transport, specification 2026-07-28, forbids this shortcut. After a client probes with `server/discover`, its fallback to the legacy `initialize` handshake MUST NOT be keyed to one specific error code. Legacy servers, the ones that require `initialize`, answer unknown pre-`initialize` requests with implementation-defined errors or not at all. A check for a single code would miss a server that returns `-32602`, another code, or nothing. The correct condition is broader: fall back on any error that is not a recognized modern error (such as `UnsupportedProtocolVersionError`), and also when no response arrives within a reasonable timeout.